**"host git credential helper returned no credential"**

This message appears in Claude Desktop on 3P when a plugin marketplace entry uses `"userGit"`, the `credentialKind` that takes the credential from the user's git credential helper, and that helper returned no credential for the repository's host. To fix it, the user runs this command in their own terminal and completes the sign-in, so that the helper stores the credential:

```
git ls-remote <repository URL>
```

The user then clicks **Retry** in the banner on the **Plugins** page.